Writing for human readers first, and never stuffing a page with keywords, is the limit placed on a simple SEO plan: one primary keyword plus 2-3 secondary ones per piece. Body copy and subheadings carry the secondary terms wherever they read naturally, while the main term appears in the URL slug, meta description, headline, first paragraph and a single subheading. This plan is the keyword strategy of the content-creation skill, which ships in the marketing plugin of Anthropic's knowledge-work-plugins repository on GitHub.